Image pulls and other outbound connections need a path of their own when a Claude Enterprise MCP tunnel stack sits behind a network forward proxy. Alongside that path, obtain the address of a forward proxy that lets the stack connect to Anthropic. Finally, check whether your organization restricts access by IP address: where it maintains an IP allowlist, the forward proxy's egress address must be added to that allowlist.